A beekeeping-supply shop lets an automated assistant draft its reorder lists, built with Claude Managed Agents on Claude Platform on AWS. The owner wants a part-time developer kept out of the stored logins and past runs, and wonders whether AWS policies reach that far into the web dashboard.

For most of these Claude Console pages they do. **Sessions** (agent sessions and event history), **Environments** (cloud sandbox configurations), **Credential vaults** (credentials for session authentication), **Memory stores** (persistent agent memory), and **Webhooks** (webhook endpoints) all read and write through the AWS gateway. IAM actions govern them, so the developer's IAM policy decides access.

The **Agents** page, which holds agent definitions, goes through the gateway as well, with one exception. An agent's **Observability** tab, which shows its session analytics, sends its requests to Anthropic directly and bypasses IAM action checks, so the policy won't block that tab.